**When does a tool call count as async, and when does it stop being "running"?**

*My background job finished a minute ago, so I assumed the call was over as far as the Claude Messages API is concerned. Is it?*

Only if you have sent the outcome. A call is async when its first result, the one in the `user` message right after the call, is a running result: a `tool_result` block with `status: "running"`. From then on, the call counts as running until its final result is in `messages`. A final result is any `tool_result` block that isn't a running one.

Your job completing on your own servers changes nothing by itself, because the API reads a call's state only from the conversation.